SK Telecom's fine-tuned Claude model, a custom version trained for the South Korean operator's customer support, generates topics, action items and summaries from customer call logs. It also breaks down complex customer issues into manageable steps for better problem-solving. This description comes from Eric Davis, Vice President of the company's AI Tech Collaboration Group, quoted in Anthropic's July 10, 2024 announcement of Claude 3 Haiku fine-tuning in Amazon Bedrock.